**How a Claude-made widget confirms changes in a connected app**

Changes to data in a connected app normally happen only after a tap on the widget. Certain cases, such as an outgoing email or message or a widget that uses Claude too, lead the app to display the details and request confirmation beforehand. Deleting something, or doing a comparable action, usually takes two taps, with the label "Tap again" appearing after the first. These safeguards belong to custom home screen widgets in Claude for Android, a beta feature for Pro, Max, and Ultra subscribers.